"Your company's knowledge shouldn't be locked in silos," argues one Anthropic README, which follows that line with "Search everything at once." The design that goes with this position regards a company's separate tools, such as email, chat, documents and wikis, as a single knowledge base that can be searched as a whole. A user submits one query, it reaches all sources, and the results come back synthesized. This is the stated philosophy of the Enterprise Search plugin, which Anthropic publishes in its anthropics/knowledge-work-plugins GitHub repository.